**Adaptive and extended thinking side by side: cache pre-warming**

Two thinking modes on the Claude API behave differently when an application pre-warms the prompt cache. Pre-warming means sending a `max_tokens: 0` request before real traffic, so that the shared prompt prefix is already cached when the first user arrives. The thinking configuration matters because it is rendered into the prompt, and cache matching works on the rendered bytes.

| | Adaptive thinking | Extended thinking |
|---|---|---|
| Setting | `thinking.type: "adaptive"` | `thinking.type: "enabled"` |
| Allowed with `max_tokens: 0` | Yes | No: `invalid_request_error` |
| Warm-up can copy the real settings | Yes | No |
| What to do | Send the same `thinking` and `effort` as real requests | Measure whether the warm-up helps |

In the adaptive column, the work consists of copying. If production calls to `claude-opus-5-6` carry `thinking={"type": "adaptive"}` and `output_config={"effort": "high"}` in the Python SDK, the warm-up carries those same two arguments.

The extended column applies to a limited group of models: only Claude 4.6 and earlier models and Claude Mythos Preview accept `thinking.type: "enabled"`. On those models, the setting is valid in an ordinary request and invalid in a zero-token one, so the warm-up necessarily differs from the traffic it is meant to serve.

Since an exact match is out of reach there, evidence has to come from a real call. Send the warm-up without the extended thinking setting, then read `cache_read_input_tokens` on the first real request afterwards. That field shows whether the request read the entry that the warm-up wrote. The outcome is tied to how each model renders its thinking configuration, so a finding on one model should not be assumed for another.